`--auto-subtitle <style>` was described as a planned flag on `quickdesign video generate` in the auto-subtitle reference of the QuickDesign skill (anthropics/claude-plugins-community repository). It would chain auto-subtitle automatically after the final concat, the step that joins video segments, so that one command produced a full UGC (user-generated content) ad with captions. A companion flag, `--no-auto-subtitle`, would opt out. The reference gave the status as "planned — not yet shipped at time of writing."

```
--auto-subtitle <style>
--no-auto-subtitle
```